A team reviewing messages flagged by automated safety monitoring on Claude Platform on AWS calls routes under `/v1/compliance/review`, which make up the Safety Cases API. IAM authorizes `GET /v1/compliance/review/cases` and `GET /v1/compliance/review/cases/{id}` through `RevealAccountComplianceReviewCases`. For `GET /v1/compliance/review/notices`, the action is `RevealAccountComplianceReviewNotices`, and for `GET /v1/compliance/review/items/{id}` it is `RevealAccountComplianceReviewItem`. Sending `POST /v1/compliance/review/cases/{id}/respond` requires `RespondToAccountComplianceReviewCase`.